# Decision guide: which part of claude-tag-troubleshoot to use

**What is the plugin, and is it relevant?** claude-tag-troubleshoot is a plugin for Claude Code, published in Anthropic's anthropics/claude-tag-plugins repository on GitHub. It is relevant when you are setting up or debugging @Claude, the agent that responds to being tagged in a connected chat surface.

**What is there to choose from?** There are three pieces. Two are skills, named `config-guide` and `debug-plugins`. The third is the command `/claude-tag-troubleshoot:debug-plugins`.

**If you need to understand how @Claude is configured,** use `config-guide`. This skill is a reference that covers:

- agents and agent scopes
- identity profiles and presets
- connections and rules
- GitHub repos
- custom instructions

**If you want the inheritance table or best practices,** `config-guide` is again the place to look, since it includes both.

**If a plugin or skill you configured in admin settings isn't loading,** run the command in the session:

```
/claude-tag-troubleshoot:debug-plugins
```

It applies the `debug-plugins` skill to the current session, then reports what it found and names specific fixes.

**If you prefer to type less,** the short form of the same command is:

```
/debug-plugins
```

**If you need to know the licensing terms,** claude-tag-troubleshoot is released under Apache 2.0.